**Exception prefixes in five Anthropic SDKs**

`anthropic.*`, `Anthropic.*`, `com.anthropic.errors.*`, `Anthropic::Errors::*` and `Anthropic\Core\Exceptions\*` are the locations of Claude API exception classes in the Python, TypeScript, Java, Ruby and PHP SDKs, in that order. The Ruby and PHP forms point to a namespace dedicated to errors. In Ruby, leaving out the middle segment and writing `Anthropic::RateLimitError` is a mistake; the correct reference is `Anthropic::Errors::RateLimitError`.